**No error when I attach a late result to a paused response, so it's fine, right?**

*My async tool loop on the Claude Messages API sends finished results immediately, even after a `pause_turn` response with a server tool call still pending. The API never rejects it, so I assumed this is the correct pattern.*

The API does accept that request, but acceptance doesn't mean the result is read as you intended. A late result is the follow-up `tool_result` for a call that you earlier answered with `status: "running"`. When it arrives with a paused response that has an unfinished server tool or MCP connector call, Claude might take it for text inside the other tool's output, tell the user, and wait.

Return the paused response without a `user` message, then send the late result after the next unpaused response.